**Steps to stop tokenless billing, and to undo it**

To end billing of linked customers without their access tokens, go to your app in the Claude Console and open **Client authentication**. The control sits under the operator service account, and a dialog box asks you to confirm when you turn it on. Going back to the default of Linked billing (Claude Platform OAuth beta), known as operator-only authentication, takes switching the same control off. It is labeled **Disable operator-only tokenless authentication**, and the API calls it `disable_operator_only_auth`.